**Q: I want GitHub Actions jobs to get Claude API tokens through a federation rule. Is anything special about using GitHub as the issuer?**

Yes. GitHub Actions is one of the well-known shared issuers, together with GitLab, Buildkite, Terraform Cloud and Google. A rule on any of these must constrain tenant identity, meaning its match has to pin down which tenant's tokens it accepts. When you create the rule with the beta endpoint `POST /v1/organizations/federation_rules`, three approaches satisfy the requirement:

- Match on an identity-bearing claim.
- Use a subject prefix that pins the tenant, such as `repo:YOUR_ORG/...`.
- Write a CEL condition that references one of those identity claims, for example `claims.repository_owner`.